A developer named Tomás maintains a terminal assistant that helps teammates arrange dashboard panels. He wants each choice Claude offers to come with a rough sketch, but his interface prints text and cannot render web markup.

In the TypeScript Claude Agent SDK, Claude's clarifying questions arrive through the `AskUserQuestion` tool, and each option can carry a `preview` field when `toolConfig.askUserQuestion.previewFormat` is set. The value `"markdown"` fits Tomás's case: the `preview` field then contains ASCII art and fenced code blocks.

```typescript
import { query } from "@anthropic-ai/claude-agent-sdk";

for await (const message of query({
  prompt: "Help me arrange my dashboard panels",
  options: {
    toolConfig: { askUserQuestion: { previewFormat: "markdown" } },
    canUseTool: async (toolName, input) => {
      // Placeholder: display the questions and previews here
      return { behavior: "allow", updatedInput: input };
    }
  }
})) {
  // ...
}
```

Claude leaves `preview` off options where a visual comparison wouldn't help, so Tomás checks for `undefined` before printing it.